All session history is readable as plain text in a database dump from self-hosted Claude Managed Agents. For that reason, the backup you make while upgrading is encrypted rather than stored as it comes out of the database. The encryption uses a backup key for the `age` tool (version 1.4.0 or later). An operator with no backup key yet generates one in two steps with `age-keygen`:

```bash
age-keygen -o cma-backup.agekey
age-keygen -y cma-backup.agekey > cma-backup.agepub
```

Afterward, `cma-backup.agekey` holds the private key and `cma-backup.agepub` holds the public key.